A marketing coordinator needs a customer list with the same columns it started with, and extra columns beside the originals would get in her way. She asks when Claude will simply replace the old entries with tidy ones.

The clean-data-xls skill from Anthropic's financial-analysis plugin (repository anthropics/financial-services) allows that in only two cases. Claude is told to overwrite data in place with computed values when the user explicitly asks for it, or when no sensible formula equivalent exists. The skill's example of the second case is encoding or mojibake repair, where mojibake means garbled text such as `Ã©`.

Otherwise the skill prefers formulas like `=TRIM(A2)` in an adjacent helper column. The coordinator therefore has to say explicitly that she wants the cells overwritten. The skill counts overwriting originals as a destructive operation, so Claude is also told to confirm with her first.